**Q: If I press Enter on the auto mode "this session isn't eligible" notice in Claude Code, am I going to see it before every single command?**

You won't. That notice tells you the server's auto mode checks aren't reaching your session and that Claude Code is making its own classifier requests. Once you press **Enter**, it doesn't appear again in that session.

There's a longer pause in one case. If the notice named a gateway, acknowledging it also keeps it from reappearing on the same machine for 24 hours. To keep it out of new sessions when a gateway is the cause, the gateway needs to pass the server's checks through.